**Q: Server dies at boot with `No agent configured`. It's the copilot-kit-ag-ui quickstart. Cause?**

The server found no agent IDs in either place it looks. In this finance assistant demo from anthropics/claude-quickstarts, the error means two things are true together. First, `ant apply agents environments` has not been run in that directory, so no `claude-lock.json` exists there. Second, the three ID environment variables are unset: `ANTHROPIC_ENVIRONMENT_ID`, `ANTHROPIC_AGENT_ID` and `ANTHROPIC_AGENT_VERSION`.

The function `loadAgentIds()` in `server/src/resources.ts` reads the lockfile, and uses those variables when the lockfile is absent. To create the lockfile, provision from the quickstart directory and start the servers again:

```sh
ant apply agents environments
npm run dev
```